**Why a gateway session compacts near 400K tokens**

A terminal session that compacts around 400K tokens despite having a 1M context window is following the default for Claude Code signed in to a Claude apps gateway with `/login`. The 1M window covers the Fable models, Haiku 5.5, Sonnet 5 and later, and Opus 4.7 and later. The 400K figure is the auto-compact window tuned for those models. Developers whose Claude Code is older than v2.1.334 don't have these defaults until they update.